The account-only systems rules of Anthropic's Claude for Financial Advisors plugin have Claude ask the advisor which accounts belong to a household when a system such as a custodian records only accounts and their owners. They describe this as "the household question the skill already asks", a skill being one of the plugin's workflows written as plain instructions. If another question is open at the time, Claude is told to ask this one in the same message.